# Architecture Decision Record: Trial Claude Sonnet 5.6 for the Catalog Bot

**Context.** The catalog bot runs on Claude Sonnet 5 through the Claude API. Most of its input tokens are prompt cache reads of one large product catalog. It never sets the `effort` parameter, which steers how deeply the model thinks.

**Prices considered** (input / output per million tokens, or MTok):

| Model | Base price | Cache read rate | Default effort |
| :-- | :-- | :-- | :-- |
| Claude Sonnet 5 | $2 / $10 | 10% of input | `high` |
| Claude Sonnet 5.6 | $2 / $10 | 5% of input | `medium` |
| Claude Opus 5.6 | $4 / $20 | 5% of input | `medium` |
| Claude Fable 5.2 | $8 / $40 | 2.5% of input | `high` |

Claude Haiku 5.5 starts from $0.10 / $0.50 and defaults to `medium`. The 5% rate also applies to Claude Sonnet 5.5 and Opus 5.5, and the 2.5% rate to Claude Fable 5.1, Mythos 5.2, and Mythos 5.1.

**Decision.** Trial Claude Sonnet 5.6. Its base prices equal those of Claude Sonnet 5, while 5% of $2 puts a cache read at $0.10 / MTok against $0.20.

**Consequences.**

1. Default effort means the default of `effort` on the Claude API, and a model listed with no value does not support the parameter. Both Sonnet models have one, but the bot would drop from `high` to `medium` unless we set a level.
2. Adaptive thinking, in which the model decides how much to think, is on by default on Claude Sonnet 5 and always on for Claude Sonnet 5.6.
3. Sizing logic is untouched, because both models have a 1M-token context window and 128K tokens of max output.